**Keeping versions aligned when tracing Claude from Rust**

Version matching is the rule to remember in Rust. To print spans for Claude requests, a program with no OpenTelemetry SDK so far adds three crates:

```bash
cargo add opentelemetry@0.33 opentelemetry_sdk@0.33 opentelemetry-stdout@0.33
```

Their version isn't a free choice. It has to equal the one embedded in the name of the Cargo feature enabled on the Anthropic Rust SDK, and that feature is `opentelemetry-0_33`:

```bash
cargo add anthropic --features opentelemetry-0_33
```